Priya is building a team of agents that compares freight quotes, and she has pasted the same nested JSON Schema boilerplate nine times, once per tool. The Claude Cookbook recipe "Multi-agent teams under latency pressure and budgets" (published September 18, 2026, Python 3.11 or newer) avoids that repetition with one small function that builds a Messages API tool definition:

```python
def tool(name: str, description: str, properties: dict, required: list[str]) -> dict:
    schema = {"type": "object", "properties": properties, "required": required}
    return {"name": name, "description": description, "input_schema": schema}
```

The function wraps the properties and the required list in an object schema and places it under `input_schema`. The recipe uses it for the client-side coordination tools (`send_message`, `wait_for_message`, `create_subagents`), and Priya's own task tools are built with the same helper, so each freight tool becomes a single call with four arguments.